**Decision guide: rating a finding in vendor-ai-review**

The vendor-ai-review skill in the ai-governance-legal plugin of Anthropic's claude-for-legal repository gives Claude rules for rating what it finds in a vendor's AI terms. Ratings are calibrated to the team's playbook, the positions recorded in `~/.claude/plugins/config/claude-for-legal/ai-governance-legal/CLAUDE.md`.

**Does the agreement contain any AI-specific terms?**
If it has none, Claude is to report that an AI-powered service is being provided under general service terms. The customer then has no contractual protection on the highest-risk items: training, liability and model changes. For any Elevated or High tier use case, this is rated 🔴.

**Is there a DPA but no AI addendum?**
A DPA handles data protection obligations. In the skill's account it does not reach training on customer data, notice of model changes, liability for AI outputs or notification of AI system failures. At Standard tier the missing addendum is acceptable; at Elevated or High tier it blocks. Claude recommends asking for an AI addendum, or at least working AI-specific terms into the next renewal.

**Does the playbook take a position on this term?**
When it does not, Claude should ask the user for a default position, an acceptable fallback and an automatic no, then write them into the CLAUDE.md file to keep the next review consistent.

**Where does the vendor's language land?**

| Vendor's language | Rating | Consequence |
|---|---|---|
| At or better than the standard position | 🟢 Aligned | No gap |
| Within fallback but worse than standard | 🟡 Note | Flagged for awareness, not a blocker |
| Outside the standard position but within fallback | 🟠 Significant | Redline needed before signing |
| Outside fallback | 🔴 Critical | Deployment should not proceed without resolution; escalate per the playbook |